Thousands of machines and millions of data points are monitored autonomously, 24 hours a day and seven days a week, without anyone needing to review them by hand. That is one of the results that Anthropic's customer case study lists for the construction and mining safety company Presien in its work with Claude.